Priya is building an internal tool for her company's meeting rooms and needs to know which permission each Zoom call requires before she fills in her app's configuration. The partner-built Zoom plugin in Anthropic's knowledge-work-plugins GitHub repository has a lookup for this. Its OAuth skill includes a reference file, `granular-scopes.md`, that maps Zoom API endpoints to granular OAuth scopes, the permission strings tied to individual endpoints.

For the Zoom Rooms, Zoom Rooms Account and Zoom Rooms Calendar endpoints, the listed scopes follow one pattern:

```
zoom_rooms:<action>:<resource>:<level>
```

The action is `read`, `write`, `update` or `delete`, and the level is `admin` or `master`. Priya can therefore parse `zoom_rooms:read:list_rooms:admin` as a read action on the `list_rooms` resource at the `admin` level, and `zoom_rooms:delete:room:master` as a delete action on `room` at the `master` level.